An in-house lawyer at a freight company needs to write to a customer that has stopped paying, and the facts are scattered across emails and her own memory. She wants them collected in one place before any drafting starts.

The demand-intake skill, invoked as `/demand-intake`, does that step. It belongs to the litigation-legal plugin in Anthropic's claude-for-legal GitHub repository. Before a demand letter is drafted, it gathers the parties, the facts, the basis for the claim, leverage, BATNA (a side's best alternative if the demand is refused) and privilege filters. It writes the answers to a structured file named `intake.md`.

Drafting happens downstream: a separate skill, demand-draft, reads `intake.md` to produce the letter. The plugin's README describes every output as a draft for attorney review, not a legal conclusion.